The "Agents" module of the Claude Academy course "Claude with Amazon Bedrock" has 7 lessons and shows two Anthropic tools in action. Claude Code accelerates development workflows. Computer Use automates UI interactions. The module also includes integration patterns for MCP, the Model Context Protocol for building modular AI applications.